If a contributor to Anthropic's k12-teacher-skills GitHub project learns of facts or circumstances that would make the representations they gave inaccurate, they have agreed to tell Anthropic, PBC. The duty covers inaccuracy "in any respect," and it applies to whatever the contributor becomes aware of. A representation here is a statement the contributor makes in the agreement, for example that their submitted work is their own original creation. This commitment is Section 8 (Notification) of the project's Individual Contributor License Agreement v2.2.